Getting an answer for a prompt that was refused inside a Claude batch takes action from the application itself. The code goes through the results of the asynchronous batch of Messages API requests, picks out each one whose stop reason is `refusal`, and sends those to another model. A second batch is one way to send them. This manual step exists because Claude Message Batches lack server-side fallback, which would otherwise do the rerouting on the server.